A user who wants Claude Desktop on Windows to drop a password saved for an SSH host starts in the environment picker, hovering over the connection and clicking its gear icon. After choosing **Edit connection…**, if that option shows, the user finds **Password saved** and clicks **Forget** next to it. When a version earlier than 18.19841.0 hides **Forget**, removing the connection is the alternative; for a connection that comes from `sshConfigs`, update Claude Desktop.